**Decision guide: where should a Claude Code session execute?**

Anthropic-hosted cloud sessions, self-hosted cloud sessions and Remote Control sessions put execution in different places, and each has its own security arrangement.

| Option | Where code runs | Isolation |
|---|---|---|
| Cloud session (default) | An isolated, Anthropic-managed VM | Provided by the VM |
| Cloud session routed to a self-hosted environment | Your organization's infrastructure | Your deployment's responsibility |
| Remote Control | Your local machine | No cloud VMs or sandboxing involved |

**Choose the default cloud session** when you want shell commands and file edits to happen in a VM that Anthropic manages. In these Anthropic-hosted environments, the VM's network access is limited from the start, and you can configure it to be disabled or to allow only specific domains.

**Choose a self-hosted environment** when your organization wants sessions on its own infrastructure and is ready to own three things: isolation, network egress and git credentials.

**Choose Remote Control** when you want to work from the web interface while execution and file access remain on your computer. The web interface connects to a Claude Code process running on your local machine. Local execution does not mean that nothing leaves the machine: session traffic goes through the Anthropic API over TLS, and while you are connected the session transcript is stored on Anthropic servers so that the conversation syncs across devices. The connection relies on multiple short-lived credentials with narrow scopes. Each serves a specific purpose and expires independently of the others, which limits the blast radius if a single one is compromised.